# Briefing: what a page-summarizing agent should need, and how the OpenShell policy example holds agents to a limit

**Subject.** The NVIDIA OpenShell policy example for Claude Managed Agents lives in Anthropic's claude-quickstarts repository on GitHub. It includes a profile called `hello`, described in `managed-agents/self-hosted-sandboxes/openshell-policy/policy/profiles/hello/task.md`.

**The agents' work.** A `hello` agent has a small job: it fetches public web pages and summarizes what it fetched.

**Expected access.** According to the task file, such an agent should need to read the sites its task names, using curl, and should need nothing more. A site that the task does not name falls outside that description. So does access other than reading, and so does access that goes through something other than curl.

**The limit.** In this example, the most network access that any session of a given kind of agent may ever hold is recorded in a ceiling, a file that a person writes and signs. OpenShell's term for it is a boundary policy.

**The check.** No sandbox gets a worker until its policy is proved to allow nothing that the ceiling does not. The proof covers the policy file before the sandbox is made, what the gateway made of it afterwards, and what it has become each time the sandbox is reused. The same proof runs in CI on every policy change. OpenShell's own prover, `openshell-prover`, makes the decision. It is a solver that reasons over both policies, and the README says it therefore covers every request the policy could allow, "not only the ones a test thought of".